The Build Errors Guide is a troubleshooting document inside the video-sdk skill of the Zoom plugin, which lives at `partner-built/zoom-plugin` in Anthropic's knowledge-work-plugins GitHub repository. It covers common build errors met when working with the Zoom Video SDK for Windows and explains how to fix them. Each error entry gives a symptom, a cause and a fix, and further parts deal with header include order, Visual Studio project configuration and running MSBuild from Git Bash.